A mobile locksmith sits in his van at seven in the morning and wants a quick rundown of the day: who he is seeing, at what time, and where each booking stands. His jobs are booked through GoHighLevel.

The `show-schedule` skill gives that view. It comes with Appointment Booking for GoHighLevel, a MakeBox plugin in the Claude marketplace. The skill shows the GoHighLevel calendar for today, tomorrow or this week, with each visit, customer, time and status.

It is meant for questions such as "what is on my calendar" and for requests about a schedule, appointments or bookings. The locksmith asks what is on his calendar today. That evening he can ask the same about tomorrow, or about this week.